**`--marketplace <source>` on `claude plugin install`**

`--marketplace <source>` was added to `claude plugin install` in Claude Code 2.1.292 (October 6, 2026). A marketplace is a source that plugins are installed from. With the flag, the command adds the marketplace if needed and then installs the plugin from it. The add step goes through the same policy checks as `claude plugin marketplace add`. The flag has this form:

```
--marketplace <source>
```